**Does disabling "Always allow" force a prompt everywhere?**

*"I turned off Allow 'Always allow' for connector tools, so Claude now asks before every tool call, correct?"*

Not every one. When this Claude Team setting (Organization settings > Capabilities) is off, users can't choose "Always allow" for connector tools that can make changes, so Claude asks each time for those. The gaps are:

- Read-only tools aren't affected.
- Claude might still edit a doc in Claude Docs without asking.
- Scheduled tasks aren't covered.
- Tasks on a member's computer in Automatically approve mode aren't covered.

To limit a tool in scheduled tasks in the cloud, set that tool to Always ask or Blocked in Organization settings > Connectors.